**`onSubSessionManagerHandle` and `onSubSessionParticipantHandle` (Zoom Video SDK for Windows)**

`onSubSessionManagerHandle` and `onSubSessionParticipantHandle` are the privilege callbacks for subsessions (breakout rooms) on the `IZoomVideoSDKDelegate` interface of the Zoom Video SDK for Windows. The first is called when the user gains subsession manager privilege and passes an `IZoomVideoSDKSubSessionManager*`. The second is called when the user gains or loses subsession participant privileges and passes an `IZoomVideoSDKSubSessionParticipant*`.

```cpp
void onSubSessionManagerHandle(IZoomVideoSDKSubSessionManager* pManager) override {
    // Called when user gains subsession manager privilege
}

void onSubSessionParticipantHandle(IZoomVideoSDKSubSessionParticipant* pParticipant) override {
    // Called when user gains/loses subsession participant privileges
}
```